Amara maintains the setup script that new hires run on their laptops. Its last line currently prints a reminder: "Now open Claude Code, register our plugin catalog, and install deploy-helper by hand." People skip that step.

The script can do the work itself, because Claude Code's `claude plugin install` command runs in the shell without starting a session. With the `--marketplace` flag it also adds the marketplace, the catalog the plugin comes from, and it does so without a confirmation step:

```bash
claude plugin install deploy-helper --marketplace your-org/plugins
```

This form requires Claude Code v2.1.292 or later. The plugin name stands alone, with no `@marketplace` suffix. A plugin that installs by running a command its marketplace names still asks for acceptance, so a script passes `--yes` in that case.